The Smarter Drafter MCP, which connects Claude to a firm's document automation engine, passes a user's answers directly into Smarter Drafter's assembly engine, the component that builds the document. According to the plugin's Claude marketplace listing, the finished document then comes back inside the Claude conversation. Three output formats are named: PDF, DOCX, and EML.